**Get Service Account Workspace Member and archived service accounts**

The Get Service Account Workspace Member endpoint, part of the Claude API's beta organization endpoints, returns 404 when the service account in the request is archived. That account is the one named by the `service_account_id` path parameter, and no membership record comes back for it. Do not confuse this with an archived workspace, for which the same endpoint responds with 400.